**Every call fails in a fresh AWS account**

A team building a recipe-recommendation site has ported its code from Amazon Bedrock to Claude Platform on AWS, the Anthropic-operated platform accessed through an AWS account. The base URL and model IDs are updated. Still, in the production AWS account, each request comes back with a federation error. The same account called Bedrock for months without trouble.

The missing piece is outbound web identity federation. It must be enabled before the first request, once for each AWS account that hasn't used Claude Platform on AWS. Until that is done, every request from the account fails with a federation error.

Amazon Bedrock doesn't require this step, which explains why the team never met it. Because the step is per account, enabling it in a staging account does not cover a separate production account. The team enables it in production and then retries.